**Q: Our end customer used EFS through another vendor until two weeks ago, with buckets in their Google Cloud project. Can their bucket for our platform go in that project?**

Have them use a separate project. With Enterprise Frontier Safeguards (EFS, in beta) on Claude Models on Google Cloud (Google managed), a project can hold EFS buckets for only one organization. Any bucket you set on a customer's user profile counts as yours, even though the customer holds it.

The lookback period is 33 days: if another organization has had EFS buckets in the project within that time, the end customer needs a different project. Two weeks falls inside it. The other organization could be another platform's, as in your case, or the end customer's own.